**Q: Task completion rate in JetBrains' benchmarks with Claude?**

It was 53%+, according to JetBrains' internal benchmarks. Anthropic's customer case study on JetBrains, the maker of integrated development environments (IDEs) that uses Claude in Amazon Bedrock, said this task completion success placed it among top-tier AI coding agents. The figure appeared next to two other internal results comparing Claude with a popular frontier LLM: 19% better documentation generation and a 59% increase in user-driven refactoring success. All three numbers are JetBrains' own measurements, and the case study does not say which Claude version produced them.